The invoice-chase skill in Anthropic's Small Business plugin routes each reminder by where the invoice came from. Invoices that originated in PayPal send directly through PayPal, with approval. Stripe invoices use Stripe's own reminder, also with approval. Everything else is queued as a real draft in the owner's Gmail or Microsoft 365 mailbox, and with no mail connector the reminder returns as copy formatted to paste. The skill favors queued drafts over plain text because they land where the owner already works and keep the thread history intact.